Kenji, a data analyst at a retailer, joins Claude Desktop telemetry to a spreadsheet by hand every month to learn which department produced which events. He would rather have the department stamped on the data as it arrives.

His administrator can do that in Claude Desktop on 3P (third-party deployments) with `otlpResourceAttributes`, labeled "Resource attributes" and available since version 1.5354.0. The key is an object of names and values, and it attaches those extra attributes to every span, metric and log:

```json
{
  "otlpResourceAttributes": { "department": "merchandising" }
}
```

Two attribute names have special rules. An `enduser.id` set here takes priority over the signed-in user's identity, so one fixed value pushed to a whole department would make its users look alike in Kenji's reports. A `service.name` set here applies to Code sessions only.